**`interaction.sequence` and `parent.source`**

`interaction.sequence` and `parent.source` are attributes of the `claude_code.interaction` span in Claude Code's beta OpenTelemetry tracing. `interaction.sequence` numbers interactions starting from 1, and the count is kept per Claude Code process rather than per session. `parent.source` records how the span obtained its trace parent: `env` means it was parented under an inbound `TRACEPARENT` value, and `none` means it began a trace of its own.